**I need sandboxed commands in Claude Code to read `~/.aws` again. How do I unhide it?**

Add the location's exact path, here `~/.aws`, to `sandbox.filesystem.allowRead` in your user settings. That restores read access for that one location while the rest of the Bash sandbox's default hidden credentials, such as `~/.gnupg` and `~/.azure`, stay hidden. If you'd like to turn the entire list off, set `sandbox.credentials.preset` to `"none"` in the same user settings file. Should your organization restrict `allowRead` to managed settings, ask your administrator to make the change. The default hiding you're overriding applies on macOS, Linux, and WSL2 with Claude Code v2.1.341 or later.